**We use the Messages API, upload documents through the Files API, and run some batch jobs. Does Enterprise Frontier Safeguards cover all of that on the Claude Platform?**

Only part of it. On the Claude Platform, Anthropic's Enterprise Frontier Safeguards (EFS) covers Messages API requests. It doesn't cover data that other features store, such as Files API uploads and code execution containers, so your uploaded documents fall outside it. The Batch API isn't supported, and neither is Claude Managed Agents. This describes EFS as announced in public beta on November 23, 2026.